**Where Claude's preprint data comes from**

Metadata about bioRxiv and medRxiv preprints sits in the servers' PostgreSQL database and is reached through their official RESTful API. Claude gets at it with nine primary tool calls. Five are searches: `search_preprints`, `search_published_articles`, `search_biorxiv_publications`, `search_publisher_articles` and `search_by_funder`. The other four are `get_preprint`, `get_categories`, `get_content_statistics` and `get_usage_statistics`. The integration that supplies these tools and sends the API queries is Claude's bioRxiv connector.